A request can be blocked twice in a row: first on Claude Opus 5.6, Opus 5.5, or Opus 5, and then again on the less capable model that Claude switched to. Changing the message and retrying is the option open to the user at that point. The second refusal comes from the fallback model, which applies its own safety systems to whatever is passed to it.